**How should my script classify the response after I change `system` on purpose and resend a Claude Opus 5.5 conversation?**

Assuming you sent it back to Claude Opus 5.5 with the beta header `thinking-binding-controls-2026-08-01` and `prefix_mismatch_behavior` unset, there are three outcomes for this prefix check test:

- A 400 error saying `bound to a different conversation` is the error case.
- A 200 response with `thinking_mismatch_allowed` entries in `input_transformations` is the no-error case. Each entry names a thinking block that failed the check and reached Claude.
- A 200 response with an empty `input_transformations` array is inconclusive. No block failed, so check that the conversation holds a thinking block from that model.

Whichever you see applies to that request only, so production code should handle both the error and no-error cases.